**Where `disableRemotePreviewScripts` and `disableBrowserExternalNavigation` go**

`disableRemotePreviewScripts` and `disableBrowserExternalNavigation`, the keys used to stop scripts in SSH and WSL HTML previews in Claude Desktop's Code tab, belong in server-managed settings or in a Claude Code MDM policy or managed settings file on the computer running Desktop. Deployments with a third-party provider should use the MDM policy or the file. Four locations are not read for these keys: the remote machine, the WSL distribution, a `policyHelper`, and Desktop's own policies.